`field-monitor` is the key that identifies the Field monitor quickstart in Claude Managed Agents. It is used both as the console key and as the template name. The template sets up an agent that scans software blogs for a chosen topic and then writes a weekly what-changed brief about it. The quickstart includes an agent definition in `agent.md` and a deployment file, `deployment-weekly-field-digest.yaml`, which schedules the agent to run once a week.